**Releasing connections at a known point in a batch script**

*My script makes its Claude calls early and then crunches data for a long time. When does the Anthropic Python SDK let go of its HTTP connections, and can I force it sooner?*

Left alone, the SDK closes the underlying HTTP connections when the client is garbage collected. There are two ways to choose the moment yourself. One is calling `.close()` on the client once the API work is done. The other is using the client as a context manager, which closes the HTTP client automatically when the block exits:

```python
from anthropic import Anthropic

with Anthropic() as client:
    message = client.messages.create(...)

# HTTP client is automatically closed
```

For your script, put the API calls inside the `with` block and the long computation after it.